# The Limits of Prompt Engineering for Claude

Changing a prompt is one of several ways to change how an application built on Claude performs, and it does not suit every goal. Anthropic's prompt engineering guidance therefore restricts its focus to success criteria that prompting can control. A success criterion is a stated standard that the application must meet, and an eval is a test that checks results against such a standard. A failing eval shows that a standard was missed, but prompt engineering is not always the best remedy.

Latency and cost illustrate the point. Suppose that a translation tool passes its quality evals yet misses its response-time target. Its developer could spend days rewording instructions, although switching to a different model is sometimes the easier way to improve both speed and expense. The word "sometimes" matters, since a model change is an option to consider and not a guaranteed fix.

Learning materials have boundaries as well. Anthropic's interactive GitHub tutorial, `anthropics/prompt-eng-interactive-tutorial`, teaches the fundamentals of prompt engineering through many examples, but its authors wrote it for Claude 3 models. Where it disagrees with Anthropic's "Prompting best practices" reference, the reference takes precedence. A different boundary separates techniques specific to Claude from the broader skill of writing prompts. For that broader craft, Anthropic provides a blog post at `claude.com/blog/best-practices-for-prompt-engineering`.

**Review questions**

1. Which two criteria can a change of model sometimes improve more easily than a prompt revision? (Latency and cost.)
2. For which models was the GitHub tutorial written? (Claude 3 models.)
3. Is every failing eval best fixed by editing the prompt? (No.)